**Q: What does /monday-brief give me?**

The /monday-brief workflow in Claude for Small Business, Anthropic's plugin for Claude Cowork, produces a one-page weekly brief. It covers five things: your cash position, last week's sales compared with the week before, what moved in the pipeline, which invoices are overdue, and the three things that need you this week. You can run it with the command or by asking in plain words:

```
give me my Monday brief
/monday-brief
```

Anthropic describes the result as having all of this on one page before you've opened a spreadsheet.